At the end of a two-week iteration, an agile coach wants to show the team whether they delivered what they promised and how the pace compares with earlier rounds. Scenario 9 of the Canopy `BUILD_PLAN.md`, in the archived anthropics/riv2025-long-horizon-coding-agent-demo repository, lists the views that the JIRA-like Canopy app must provide once a sprint has been created, started and completed.

Under Reports > Burndown Chart, the completed sprint must show an ideal line against an actual line, and the tester hovers on data points for details. The Velocity Chart must include the sprint in its history and show both sprints after a second one is completed. The Sprint Report must list completed issues along with commitment versus completion stats. On the dashboard, which is the home view, recent activity must show the sprint completion.